Getting the answer text of a Claude API response to begin a little earlier is sometimes possible without touching how much the model thinks. The approach is to stream no readable content during the thinking phase. All of the thinking still happens, and any gain comes in the start of the text after it, which can be sooner but is not guaranteed to be. This is one of the choices offered by the `display` field on the thinking configuration.